**"Claude cannot access that resource" in the GitHub integration**

The message "Claude cannot access that resource" in Claude's GitHub integration means that Claude couldn't reach the repository you picked or pasted. If the repository exists, it's most likely private and Claude doesn't have access to it yet. Select the **here** link in the message to open the Claude GitHub App installation page on GitHub. There you can grant access yourself or request it for a repository owned by an organization you don't administer. After access is granted, pick the repository again.